**A procedure that starts on your word**

Lena, a freelance developer, commits work the same way every time: run the linter, stage the changes, write a message in her client's format. She keeps the steps in a text note and pastes them into Claude Code whenever she is ready to commit.

The note belongs in a Claude Code skill, a `SKILL.md` file of instructions, written as task content. Task content gives Claude step-by-step instructions for a specific action, such as a deployment, a commit or code generation. It differs from reference content, which supplies background knowledge like style guides.

Task skills are often actions a user wants to invoke directly with `/skill-name` rather than letting Claude decide when to run them. Lena names hers `commit`, writes the steps as a numbered list and types `/commit` when she is ready. Adding `disable-model-invocation: true` to the frontmatter prevents Claude from triggering it automatically.